A sales representative messages the help desk: he clicked through Google's permission page in his browser, left an unfamiliar box empty to be cautious, and Claude Desktop never finished signing him in.

His company uses in-app Google sign-in, available in Claude Desktop 19.28495.1 or later, to connect Claude Desktop on 3P (the desktop app configured for third-party inference) to Claude Models on Google Cloud (Anthropic managed). That service is the Claude API, operated by Anthropic and billed through Google Cloud. During this sign-in, Google can show a checkbox labeled **See, create, edit, and delete your Anthropic-managed Claude Platform resources**. Users must select that checkbox to finish signing in.

The help desk tells him to click **Sign in with Google Cloud** again and select the checkbox when Google shows it. The administrator also adds the exact label to the rollout instructions so that other users know to select it.